A product launch has wrapped up, and Hannah, an operations lead, wants to tidy away Claude's setup in the launch team's Slack channel. She assumes she can restore it if a follow-up project starts.

She can't. With the Claude Tag API, the beta API that Claude Enterprise organizations use to manage Claude in Slack channels, `DELETE /slack_channels/{id}` is permanent. It erases what Claude Tag holds for that channel: its settings, bundle attachments (bundles give a channel tools, credentials and network access), sessions, transcripts, memory, routines and artifacts. The channel in Slack itself isn't changed.

Because Hannah may want Claude's memory and routines later, the better step is to set `enabled` to `false` with `POST /slack_channels/{id}`. That turns Claude off without removing the channel, which would also send it back to workspace settings that can turn Claude on again.